Code that reads `name` on a role-based access control (RBAC) role in the Anthropic TypeScript SDK uses a field deprecated on 2026-10-07, when version 0.132.0 introduced `display_name` on those roles. For listing workspaces, narrowing the results by ID arrived as the `ids` filter in version 1.5.0 (2026-11-04), after 0.132.0 had already brought the `include_default` parameter.